**Postponing a question from an MCP server's task**

When a background MCP task asks something you are not ready to answer, Claude Code lets you put it off without sending the server any reply, and the question waits for you in `/tasks`. Since version 2.1.325, dated November 13, 2026, the key that does this "answer later" step is Esc.